**How many plugins are in knowledge-work-plugins, and what are they?**

Anthropic open-sourced 11 plugins in the anthropics/knowledge-work-plugins GitHub repository, describing them as built and inspired by its own work. The eleven are productivity, sales, customer-support, product-management, marketing, legal, finance, data, enterprise-search, bio-research and cowork-plugin-management. The last one, cowork-plugin-management, is for creating new plugins or customizing existing ones. You can install them directly from Claude Cowork, browse the full collection on GitHub, or build your own.